**`histchars=` and `HISTFILE=/dev/null`: the two history settings**

`histchars=` and `HISTFILE=/dev/null` control how the shell behind a worker's `bash` tool deals with history on a self-hosted Claude Managed Agents server. The empty `histchars=` keeps `!` from being taken as a reference to command history. `HISTFILE=/dev/null` means no history file is read or written. Both are set on the line that starts a local experimental worker:

```bash
histchars= HISTFILE=/dev/null INPUTRC="$HOME/.config/cma/worker.inputrc" \
  ant beta:worker poll --workdir "$HOME/cma-workspace"
```

`INPUTRC` names a file that turns off completion. The three together make the shell run each command as the agent wrote it.